Priya maintains a mid-sized web app and has been running three Claude Code windows side by side, pasting findings from one into another and keeping a to-do list in a text file. She wants one place to give orders.

Claude Code agent teams fit this work. The feature is experimental and disabled by default, so she first sets `CLAUDE_CODE_EXPERIMENTAL_AGENT_TEAMS=1` in her settings.json or environment. In a team, one session is the lead and the other Claude Code instances are teammates, each with its own context window. Priya controls the team by telling the lead what she wants in natural language. The lead then handles team coordination, task assignment and delegation based on her instructions. She might type:

```text
Spawn three teammates: one for the frontend, one for the backend, one for tests.
```

Spawning teammates requires an interactive session.